For a museum's collection catalog, a developer is deciding where to build the part that cross-checks hundreds of artifact records against a loans database. The plan is for Claude Opus 5.5 to loop over the records in code, call the lookup tool for each, and report only the mismatches. Her first sketch puts this in Managed Agents.

That placement won't work. The technique she describes is programmatic tool calling, where Claude calls your tools from code running in a code execution container, and Managed Agents does not offer it. The Messages API does. She sends the cross-check as a `/v1/messages` request with Claude Opus 5.5, includes the code execution tool at `code_execution_20260120` or later, and defines her lookup tool alongside it. The code filters the results, so only the final output enters the context window.